Tool search lets Claude find tools on demand through one `tool_search` tool, and it suits libraries that are large or still expanding. The Claude Cookbook recipe "Tool search with embeddings" (November 24, 2025) suggests considering it when a tool library grows over time and manual curation becomes impractical. A second trigger is the need to support domain-specific APIs with hundreds of endpoints, for instance database operations, internal microservices or third-party integrations.